"Bad actor," as the breakdown-diagnosis skill of the Claude for Manufacturing plugin defines the term, means the asset causing the most downtime. The skill's batch mode produces a ranked list of such assets. According to the skill, that list is what maintenance managers actually use to decide where to spend, whether on a rebuild, a replacement, a PM (preventive maintenance) overhaul, or a spare that nobody currently stocks.